Handing work over to colleagues when leaving a Claude Team or Enterprise organization takes a permissions change by the departing member if that work is in a project with private visibility. They can let the whole organization edit the project, or invite particular people and grant them "Can edit". Without that change, remaining members can't access the private project after the removal. In the new version of projects (beta), a removed user's projects are closed to other members and remain with that account.